After revising the instructions in a skill his reporting team uses, an analyst wants to add the updated edition to that same skill on the Claude platform. The operation for this in the beta Skills API is Create Skill Version, which is a `POST` request to the skill's versions collection:

```
POST /v1/skills/{skill_id}/versions
```

He puts the identifier of the existing skill in place of `{skill_id}`. The path has no `{version}` segment, unlike the operations that fetch, download or delete one particular version. The HTTP method matters here, because the same path with `GET` is a different operation, List Skill Versions, which reads the existing versions and does not add one. Sending `POST` is what creates the new version.